**Why input tokens stay the same after switching to a file ID**

A developer who replaces an attached PDF with a short reference might expect the input token count to fall, but it stays where it was. For each request, the Claude API hands Claude the complete file behind the reference, so the file's content is counted as input tokens every single time. That reference is a file ID, returned when a file is uploaded to the Files API. What changes is the amount of data the app transmits. What does not change is the cost of having Claude read the file.